**Q: We moved our docs MCP server to port 8080 and updated the tunnel route. Since then, status 421 on every call. What did we forget?**

The server's allowed hosts need the new value. Requests that come through a Claude Enterprise MCP tunnel carry a `Host` header holding the host and port of the route's internal URL, and a 421 means that the server refused that header. The tunnel's proxy passes the refusal back unchanged and logs it as `request completed` with status 421.

Add the host and the port together to the server's allowed hosts, for example:

```
docs-mcp.example.corp:8080
```

The edit belongs in the MCP server's settings. On a research preview tunnel, this fix assumes release 3.0.0 or later.